**Q: I've stored my MCP OAuth credentials in a Claude Managed Agents vault. How does a session pick them up, and how does it know which credential belongs to which server? By the server name I set on the agent?**

By URL, not by name. A vault is the store where Anthropic manages credentials for you, and each MCP (Model Context Protocol) credential in it is tied to one MCP server URL. Anthropic pairs credentials with the agent's declared servers by matching those URLs.

To make the vault available, list its ID in `vault_ids` when you create the session:

```json
{
  "agent": "agent_abc123",
  "environment_id": "env_abc123",
  "vault_ids": ["vlt_abc123"]
}
```

If the agent declares `https://mcp.linear.app/mcp`, the vault needs a credential tied to that URL.